**How to create an Enterprise Frontier Safeguards workspace in the Claude Console**

These steps are for an Organization Admin whose company offers Enterprise Frontier Safeguards (EFS) to its customers on Claude Platform and has already connected its own storage bucket. Amazon Bedrock has a separate procedure. If all your customers hold their own key and bucket, skip this step of the setup.

1. Open the Workspaces page at `https://platform.claude.com/settings/workspaces`, in the organization that carries your customers' traffic, and follow **Create workspace**.
2. Select **Enterprise Frontier Safeguards**.
3. Choose your bucket for both storage settings.
4. Select your customer-managed key if you use one. Keys are optional.
5. The page may ask a question about your end users. Answer it by applying Anthropic's test for promptable and non-promptable offerings.
6. If your answer is **No**, either pick a user profile for your whole application or let setup create one, which sends your answer to Anthropic.

Once the workspace exists, check the result on the same Workspaces page. Open the workspace's side panel and find **Case review by**. It should read **My organization** or **My organization (approved user profiles only)**.

Hold off on test requests until Anthropic has approved your first user profile. There are two ways to reach that approval: onboard your first customer, or use a single user profile for your whole application. The second route is the kind of profile that step 6 deals with.